**Making a Bedrock custom endpoint readable and fully featured in Claude Code**

Routing Opus 4.7 through an Amazon Bedrock custom model ARN raises two issues in Claude Code: the `/model` picker would show the raw ARN, and ID-based detection may leave effort levels and thinking disabled. Four exports handle this, with the first pinning the ARN and the others setting the label, description, and capability list on the `ANTHROPIC_DEFAULT_OPUS_MODEL` family of variables:

```bash
export ANTHROPIC_DEFAULT_OPUS_MODEL='arn:aws:bedrock:us-east-1:123456789012:custom-model/abc'
export ANTHROPIC_DEFAULT_OPUS_MODEL_NAME='Opus via Bedrock'
export ANTHROPIC_DEFAULT_OPUS_MODEL_DESCRIPTION='Opus 4.7 routed through a Bedrock custom endpoint'
export ANTHROPIC_DEFAULT_OPUS_MODEL_SUPPORTED_CAPABILITIES='effort,xhigh_effort,max_effort,thinking,adaptive_thinking,interleaved_thinking'
```